# Dynamic Filtering and Zero Data Retention in Claude's Web Tools

Web search and web fetch are server tools in the Claude API, which means the API executes them and the application does not. Both tools come in dated versions, and the version determines how a tool relates to Zero Data Retention (ZDR).

The basic versions, `web_search_20250305` and `web_fetch_20250910`, qualify for ZDR. Starting with the `_20260209` versions, both tools add dynamic filtering, in which code execution is used internally to apply filters against search results. A developer does not have to declare a `code_execution` tool to get this. When dynamic filtering runs, the API provisions code execution for the request on its own, and search and fetch share one execution container. A request that does declare a code execution tool next to these versions must use `code_execution_20260120` or later, because older versions are rejected in that combination.

That internal dependence on code execution is the reason the `_20260209` and later versions are not ZDR-eligible by default. They can still be used with ZDR once dynamic filtering is turned off. The switch is the `allowed_callers` field, which states how a tool may be called:

```json
{
  "type": "web_search_20260209",
  "name": "web_search",
  "allowed_callers": ["direct"]
}
```

With `["direct"]`, only direct calls from Claude are permitted, and the internal code execution step is bypassed.

One limit applies to web fetch in every ZDR-eligible configuration. When Claude fetches content from a website, the publisher of that site might retain any parameters that were passed to the URL.